A site reliability manager held off earlier in the summer of 2026 on centrally granting her engineers their Claude tool links, because the capability was in beta and her team lives in Datadog and Slack. At the end of August she checks again.

Anthropic's update of August 24, 2026 answers both concerns. It said enterprise-managed authorization, which lets admins provision MCP (Model Context Protocol) connectors through their identity provider, was generally available. It had added support for Datadog, Notion, and Slack, alongside existing support for Asana, Atlassian, Canva, Figma, Granola, Linear, and Supabase. Exa, Miro, and Zoom were listed as coming soon. Her two main tools were covered as of that date, while a team depending on Miro or Zoom still had to wait.